By default, the reg-feed-watcher skill in Anthropic's claude-for-legal repository (regulatory-legal plugin) puts its digest in the chat. Whenever the output has one or more items above FYI, it also writes a shareable Markdown file, unless the user's CLAUDE.md explicitly sets `Digest output → chat only`. The file goes to the `Digest output path` set in `~/.claude/plugins/config/claude-for-legal/regulatory-legal/CLAUDE.md`. If that setting is absent, the default location is `~/regulatory-legal-digests/reg-digest-YYYY-MM-DD.md`.